**Why a shell variable is missing in an eval run**

A variable exported in your shell may be invisible to a Claude Code plugin while it's being tested, because `claude plugin eval` (v2.1.269 and later) holds back most of the environment. What passes is an allowlist that covers `PATH`, locale, proxy and certificate settings, model provider selection and authentication, and most `ANTHROPIC_*` and `CLAUDE_CODE_*` configuration. For a value outside that list, such as a toolchain setting, give it a name of the form `EVAL_*`.